**Empty user columns on a Bedrock deployment**

An IT administrator deploys Claude for Outlook on Amazon Bedrock, points it at a custom OpenTelemetry collector, and finds no email address or organization on any trace.

Six attributes of `agent.query`, the root span of each Claude for M365 turn, depend on how the user signs in: `user.email`, `user.bucket`, `user.account_uuid` (Claude account UUID), `organization.id` (Claude organization UUID), `org.rate_limit_tier` (subscription tier), and `org.type`. They are sent only with a Claude account or Claude for Government sign-in, with two exceptions:

- Members who sign in through the Enterprise Admin Console get `user.email`, `user.bucket`, and `user.account_uuid`, and none of the other three.
- Claude for Government sign-ins never get `org.rate_limit_tier`.

On her direct-provider deployment, one way to attribute spans to people is a per-user resource attribute set through the `otlp_resource_attributes` configuration key.